**Computer use on Amazon Bedrock: toolset required for Claude Opus 5.6**

Computer use with Claude Opus 5.6 on Amazon Bedrock depends on the `computer_toolset_20260801` toolset. The `computer_20251124` tool, which Claude Opus 5.5 accepts on Amazon Bedrock, gets a 400 error from Claude Opus 5.6. Migration therefore has two parts for anyone using that tool: move to the toolset, and update the agent loop that handles computer use.